Owen builds a news companion and wants Claude to look things up for recent events but answer settled questions directly. Offering a search function is the easy part; telling Claude when to use it is what he lacks.

Under `tool_choice={"type": "auto"}`, Claude decides whether to call a tool, and the system prompt guides that decision. The Claude Cookbook "Tool choice" notebook uses this Python prompt with `claude-haiku-5-5` and a mock `web_search` tool:

```python
from datetime import date

system_prompt = f"""
Answer as many questions as you can using your existing knowledge.
Only search the web for queries that you can not confidently answer.
Today's date is {date.today().strftime("%B %d %Y")}
If you think a user's question involves something in the future that hasn't happened yet, use the search tool.
"""
```

It prefers existing knowledge, limits searches to uncertain queries, supplies the current date, and sends future-looking questions to search.